**`BetaComputerCursorPositionResult` versus `None` returns**

`BetaComputerCursorPositionResult` carries the `x` and `y` values that `cursor_position` returns in a Python driver for the Claude SDK's beta computer toolset. The `type` and `key` methods differ: both return `None`. `type` enters `input.text`, and `key` presses `input.text` with the count `input.repeat or 1`. In this code, `self.display` is your own wrapper around the desktop:

```python
def cursor_position(self, context, input) -> BetaComputerCursorPositionResult:
    x, y = self.display.cursor()
    return BetaComputerCursorPositionResult(x=x, y=y)

def type(self, context, input) -> None:
    self.display.type(input.text)

def key(self, context, input) -> None:
    self.display.press(input.text, input.repeat or 1)
```